Prerequisites for Workload Identity Federation with GitHub Actions, which authenticates workflows to the Claude API with short-lived tokens, include three items:

- Your Anthropic organization ID, shown in the Claude Console at `platform.claude.com/settings/organization`.
- Permission to create service accounts, federation issuers and federation rules in the Claude Console for your Anthropic organization.
- A GitHub repository where you can edit workflow files and grant the `id-token: write` permission.